A new line lead is standing next to a stalled packaging machine and cannot remember any command for getting help. All she can think to type is what is in front of her.

That is enough in Claude for Manufacturing, whose README says users need not memorize anything: they describe what they need and the right skill picks it up. The plugin's breakdown-diagnosis skill, which ranks the likely causes of a machine failure, is meant to be used when someone says things like:

- "the machine is down"
- "what's wrong with this machine"
- "why does this keep failing"
- "diagnose this"
- "which machines are hurting us most"

The phrases cover a single stoppage, a repeat failure, and a comparison of machines across the plant. For ranking bad actors across every asset, the skill has a batch mode.